Photographers manage their libraries through an agent on Claude Fable 5.1. Three requests arrive: tag the wedding shots by location, clear out duplicates permanently, and "my exports look washed out, any idea why?" The developer wants different handling for each.

The autonomy block, a system prompt addition for Claude Fable 5.1, draws the boundary:

```text
For reversible actions that follow from the original request, proceed without asking. Stop only for destructive actions or genuine scope changes the user must decide.
```

Tagging can be undone and follows from the request, so the agent proceeds. Permanent deletion is destructive, so it stops for the user. The third message falls under the block's exception: when someone is describing a problem, asking a question, or thinking out loud, the deliverable is an assessment. The agent reports what it finds about the exports and applies no fix until the photographer asks.